While a commerce agent from anthropics/commerce-agents works, the web layer shows an activity line: a few words for whoever is waiting. Those words reach it as the `tool_call` event's `label`, and the call itself never receives them, since the executor removes them beforehand. Presentation tools and the tools built by the MCP servers lack this field. Any other tool may accept it in first position as the `status` argument, provided by `with_status` in `commerce_common/execution.py` and explained a single time in the prompt by `status_rule`.